**Q: I run a small practice and my senior paralegal likes doing bills her own way. I'm guessing the paralegals who praise EvenUp were eager from day one?**

Not the one quoted in Anthropic's customer case study on EvenUp, the Claude-based AI platform for personal injury firms. That paralegal, at an Ohio personal injury firm, had been doing medical billing spreadsheets for over 25 years and began reluctantly: "At first, I was hesitant to give up control, but with the way our firm is growing, I just don't have the time I used to." The paralegal went on to call EvenUp "a huge stress relief" and said, "It helps us move cases faster, benefits the client, and supports the whole firm."